**I used to set `persistent` on Monitor in Claude Code so a watch would never time out. What happened to it?**

Claude Code 2.1.271 replaced the no-timeout `persistent` option. Watches started with the Monitor tool now always have a deadline. The deadline is at most 30 minutes, and in single-prompt `-p` runs it is at most 10 minutes. Along with the deadline, a watch notifies Claude to re-arm it. Something that needs watching for longer than the limit is therefore handled by Claude re-arming the watch, not by one watch that runs with no timeout.